If `web_fetch` or `web_search` seems confined to certain hosts in a Claude Managed Agents session (the product is in beta), check how the environment's networking is set. Self-hosted environments leave these two tools unlimited at the environment level, and so does `unrestricted` networking. The case where the environment does confine them is `limited` networking, because its host list covers both web tools too. That list is the `allowed_hosts` setting.